**Keeping overlay markers aligned with a floor plan**

A tool that draws markers on a 2000x1500 px floor plan will misplace them if it applies raw coordinates from Claude Sonnet 4.6, because that standard-tier model works on a 1269x952 px downsized copy and reports absolute pixels for the copy. The tool can shrink the plan itself before sending, or convert the coordinates back to the original scale. To be told about an oversized plan through an error, with no resizing, it marks the Claude API image block with `"oversized_image": "error"`.